A cloud architect runs long Claude Code sessions that send much of the same context again and again. His team currently uses an Anthropic Console API key and plans to switch to Amazon Bedrock. He wants to know whether the reuse of repeated prompt content will carry over unchanged.

The feature in question is prompt caching. In Claude Code it works the same way on most providers, but Amazon Bedrock is the exception: support there varies by model. He shouldn't assume that every Claude model in the Amazon Bedrock model catalog supports it.

Before setting `CLAUDE_CODE_USE_BEDROCK` for the team, he should confirm prompt caching support for the specific Claude model that they intend to run on Bedrock, and check again whenever the team changes to another model.